An operations manager starts a cloud Cowork session from a claude.ai chat and finds a plugin active that he expected to be dormant. Its author had told him it ships switched off, using `defaultEnabled: false`.

In this kind of session that value has no effect. The plugin is a synced one, meaning it comes from his claude.ai account and loads as `<name>@synced`. When Claude Code loads a synced plugin in a cloud Cowork session begun from a claude.ai chat, it ignores `defaultEnabled: false`.

The control that works is on claude.ai: he turns the plugin off for his account. If he does that while the session is running, he keeps working and starts a new session if nothing changes after a few messages. That route isn't open when his organization requires the plugin.